**Right endpoint, still "Invalid ... format" on a file ID**

*Q: I double-checked everything. My `claude_gen_file_...` ID is going to the generated-file path in the Claude Compliance API, just as it should, and I still see `Invalid claude_gen_file_id format`. Was the file deleted?*

This 400 `invalid_request_error` is about the form of the ID in the path. When the endpoint is already the correct one, the explanation is that the ID was truncated or altered. Go back to the response that returned it and copy the value again.

The same reasoning covers `Invalid claude_file_id format` from `/v1/compliance/apps/chats/files/*` when you sent an ID type those endpoints accept. A deleted or nonexistent resource usually shows up as a 404 that names the resource.